Discernment-nudge, a Claude skill in Anthropic's anthropics/skills repository, states its own reason for existing: people often take an AI answer at face value, especially when it is confidently written and well-structured. The skill calls that usually fine. It singles out substantive answers the user will act on by spending money, making a health decision, citing a claim or committing to a plan. For those, it says, a small moment of reflection can catch a bad assumption or a missing piece of context before it matters, and the skill adds that moment gently, without getting in the way of the answer.